Two Claude API features share one set of qualified zero data retention (ZDR) terms: no storage of prompts or Claude's outputs, and caching of the JSON schema alone for up to 24 hours since it was last used, with restrictions for Covered Models. One is structured outputs, which fits responses to a JSON schema. The other runs on the same grammar pipeline and is called strict tool use, written as `strict: true` on tools.